**Extra requirements for runners that serve Claude Tag sessions**

*Q: Our self-hosted runner is on Claude Code 2.1.224, which I understood to be the minimum. Is that good enough for Claude Tag sessions too?*

No. Version 2.1.224 is the general floor for a Claude Code self-hosted runner, the process that executes cloud sessions on your infrastructure. A runner that serves Claude Tag sessions has two stricter requirements:

- Claude Code v2.1.229 or later
- `python3` on the runner's `PATH`

Python is required because the hooks that the control plane supplies for Claude Tag sessions run `python3`. Update Claude Code on that host and make sure the runner can find `python3` on its `PATH`. Self-hosted environments are in public beta on Team and Enterprise plans.